Sentry issues can be triaged on a schedule without running a host process, because a Claude Managed Agents deployment starts the session on a cron schedule. For issue triage and Seer root-cause analysis, the agent relies on an MCP OAuth credential that is refreshable and kept in a vault, and setup is guided by Sentry's Agent Plugin. Anthropic's claude-quickstarts repository shows this arrangement in the quickstart called Managed Agents: Sentry.